Which model a new Claude Tag session in Slack begins with depends on the nearest level that specifies one. A channel that sets nothing takes its workspace's choice, and a workspace that sets nothing takes the organization's. Only models the organization permits for Claude Code are offered. Admins make the organization-wide choice on the main Claude Tag page, in the row labeled `Model`, and override it for one workspace or channel with the `Model` setting on that page's General tab.